# Design note: modeling deleted chats in a Compliance API integration

An integration that tracks claude.ai chats through Anthropic's Compliance API should distinguish how a chat was removed, because the read results differ.

| How the chat was removed | Reading the chat |
| --- | --- |
| A user deleted it in claude.ai | Succeeds, with `deleted_at` populated and no message content |
| A Compliance API call hard-deleted it | 404 |
| The organization's retention policy removed it | 404 |

**User deletion.** The chat stays listed and readable, so the integration detects the deletion from `deleted_at` and not from an error. Attached files, generated files and artifacts usually go with the chat, so reads of those items can fail while the chat read succeeds.

**The chat 404.** The type is `not_found_error` and the message names the ID:

```text
Chat conversation not found: 'claude_chat_01H5CWunD7RpVJ5bHa8RCkja'
```

Besides the two removals in the table, this error has a third cause: the chat belongs to an organization the calling key cannot read. To validate the ID, find a recent `claude_chat_created` or `claude_chat_viewed` record in the Activity Feed, the API's list of activity records. A recent record paired with a failing read means that the chat is hard-deleted or outside the key's scope.

**Limits of the Activity Feed.** A retention-policy deletion writes no `claude_chat_deleted` activity. The design must not treat the absence of that record as proof that a chat survives.

**What outlasts a deleted file.** Its content is gone, yet its activity records stay in the feed for the 6-year retention window. The integration can keep querying a file's history during that window even though it can no longer fetch the content.